**Setup steps for a Google Workspace admin**

An admin who manages Google Workspace and is preparing it for use with Claude has a set of setup steps written for that role. They apply to the Google Workspace connectors, the integrations that let people edit Google Docs, Google Sheets and Google Slides live with Claude. To find the admin's steps, go to support.claude.com and open the article named "Use Google Workspace connectors".